**Worked example: an HVAC contractor's Ideal Customer Profile**

The guide for the lead-finder skill in Anthropic's Small Business plugin illustrates its method with an HVAC contractor's customer export of 340 rows. The goal is an Ideal Customer Profile, a description of the customers worth finding more of.

The method compares the top and bottom quarters of customers by value across industry or trade, company size (employees, locations, revenue band), geography (distance from the owner, urban or rural), arrival channel (referral, search, ads, walk-in), first purchase, and season or month of arrival. In the example, the top quarter were commercial property managers with 3 or more buildings, within 25 miles, who came by referral and began with a maintenance contract rather than a repair. The bottom quarter were single-property residential customers who came from a search ad and began with an emergency repair.

The profile is written back in the skill's two-part form:

```
Best customers look like:
  Commercial property managers with 3+ buildings, inside 25 miles.
  Usually arrive by referral.
  First job is a maintenance contract, not an emergency call.

Worst customers look like:
  Single-property residential from search ads calling for an emergency fix.
  They pay once and never come back.
```

The second part is the counter-pattern, included when it is clear. The guide says it matters as much as the first part, and that a finding such as "Anyone under 10 employees churns inside a year" saves more money than any targeting criterion.

Shown the profile, the owner replies: "Right, but property managers with more than about 15 buildings go to the big regional firms. Cap it." According to the guide, that correction is worth more than the entire enrichment step, and it surfaces only when the profile is shown back.